Zero Data Retention (ZDR) does not currently cover Claude Managed Agents, Anthropic's beta agent harness. The cause is its stateful design, in which conversation history, sandbox state and outputs are stored server-side. There is one exception: self-hosted Claude Managed Agents under Legacy ZDR. In that arrangement the whole service runs on your own infrastructure and you store the session data yourself.